A utility company's outage-help assistant works on the Claude API, and a second team is bringing it to Microsoft Foundry. They copy the beta name `thinking-binding-controls-2026-08-01` along with the code that sends it, and assume the controls for stale reasoning carry over unchanged.

That beta concerns preserved thinking, where each replayed `thinking` block must match the conversation that produced it. Platforms that offer these betas use the same names but take them differently, so a correct name doesn't mean the sending code is correct. A preserved-thinking migration establishes early which platform the code targets: Claude API, Claude Platform on AWS, Amazon Bedrock, Google Cloud Vertex AI or Microsoft Foundry. The team checks availability and the platform's own documentation instead of assuming. It also confirms the model, since the check applies only to models with preserved thinking, such as Claude Opus 5.5.